**`CLAUDE_CODE_SESSIONEND_HOOKS_TIMEOUT_MS`**

`CLAUDE_CODE_SESSIONEND_HOOKS_TIMEOUT_MS` overrides the time budget that Claude Code gives to SessionEnd hooks. The value is in milliseconds. It applies when a session exits, when you run `/clear`, and when you switch sessions with the interactive `/resume` command. The same number has a second job: any hook that sets no `timeout` of its own uses it as its timeout.

```bash
export CLAUDE_CODE_SESSIONEND_HOOKS_TIMEOUT_MS="10000"
claude
```

This example sets a ten-second budget.